**Outline wanted: daily job that checks stored Security posture activities against the Compliance API endpoint.**

Trigger it after the day's daily re-read of the Activity Feed completes, so that late activities are already stored. Then:

1. Use List organizations to get the `uuid` of each linked organization.
2. Call the Security posture endpoint once per organization.
3. Apply the set-aside rules, which remove what cannot be compared.
4. Group the remaining stored attestation activities by security control and keep the newest by `created_at`, leaving one activity per control or none.
5. Find the single decision-table row that fits each remaining control; its verdict is Match, Expected, or Look into.
6. Act on the verdicts. Most Look into results wait until the next run that reads the organization shows them again.